# Worked example: telling which field an identifier belongs to

Suppose an engineer is working with `anthropic_beta_claude_tag_slack_workspace`, the resource in the public beta Anthropic Terraform provider that represents a Slack workspace an organization has connected. The resource has a nested `sources` schema with an entry for each of several settings, including `sources.guest_policy`, `sources.instructions`, `sources.model` and `sources.reply_mode`, and the attributes under those entries are read-only. The engineer has four values and wants to match each to a field under `sources.model`. The prefix narrows down each case.

**A value beginning with `slws_`.** This prefix marks a workspace's identifier. It fits `sources.model.slack_workspace.slack_workspace_id`, the single string in the `slack_workspace` block. The same block, with the same field, exists under `sources.guest_policy` and `sources.instructions`.

**A value beginning with `slch_`.** This prefix marks a channel identifier, which fits `sources.model.slack_channel.slack_channel_id`, the one string attribute of the `slack_channel` block; `sources.instructions.slack_channel` has the same shape. The prefix alone does not settle the match, because parent channel identifiers start with `slch_` too.

**`C0456EFGH`.** This is the documentation's example of Slack's own identifier for a channel, which starts with `C` or `G`. It belongs in the `slack_grid_channel` block, inside the nested `slack` attribute that holds Slack's identifiers for the channel under another workspace:

```
sources.model.slack_grid_channel.slack.channel_id
```

**`T0123ABCD`.** A leading `T` marks Slack's identifier for the workspace the channel is in, and this value is the documentation's example. It sits beside the previous field:

```
sources.model.slack_grid_channel.slack.workspace_id
```

A workspace can thus be identified in two styles within `sources.model`: `slack_workspace_id` with `slws_`, and the Slack-issued `workspace_id` with `T`.